Three questions cover the first pass on a proxy certificate that Anthropic won't accept. Is the server certificate still within its validity, or has it expired? Does its Subject Alternative Name match `*.<tunnel-domain>`? Has the certificate authority that signed it been registered with Anthropic for this particular tunnel? Ask them whenever the proxy of an MCP tunnel on Claude Platform, a research preview feature, logs the inner TLS error `tls handshake failed`.